Source code review, teardowns, technical experts and damages experts remain separate work products even after a claim chart or element chart exists. The chart's role toward them is to route to them, without standing in for them. This boundary on expert analysis is one of the stated limits of `/claim-chart`, a skill in the `litigation-legal` plugin of Anthropic's claude-for-legal repository.